**`budget=None` versus no `budget` argument in `sessions.update`**

The `budget` parameter of `sessions.update` in Claude Managed Agents (beta header `managed-agents-2026-04-01`, Python SDK `anthropic>=0.121.0`) treats `None` and absence as two different requests. A session budget is an enforced cap on one session's list cost. Passing `budget=None` is an explicit removal: the cap is cleared, permanently. Leaving `budget` out of the call is a preserve: whatever cap the session has stays in place.

```python
BETAS = ["managed-agents-2026-04-01"]

# Explicit removal: the session becomes uncapped for good
client.beta.sessions.update(session.id, budget=None, betas=BETAS)
```